One level higher for every user, with the path upward paved: that is how Anthropic defines the job of a Claude Cowork deployment. Reaching Level 4, departmental plugins, within the first month is not required of anyone. Starting at Level 0, chat Q&A, is perfectly fine on day one, and Anthropic wrote that almost everyone was at that level. These expectations come from the five-level maturity model in the guide "Deploying Claude across your organization."